Only one string has to be stored in a configuration file to target Claude Opus 5.6 on the Claude API. The model has no dated ID and no alias alongside it, so there is no choice to make between two forms of the name. The value to send is fixed:

```text
claude-opus-5-6
```

A script that appends a date to model names should leave this one as it is, since the Claude Opus 5.6 ID carries no date suffix.